High usefulness to Claude users is what can bring an MCP connector's directory listing a closer look from Anthropic. A submitted server is scanned automatically and by default approved as a Community connector. Listings that are then flagged as highly useful may be escalated, and an automatic assessment determines that escalation. The process that an escalated listing enters is called Verified review.